**I found SEP-2149 while reading about MCP governance. Can I treat it as the up-to-date rulebook?**

Treat it as a historical record. SEP-2149, titled "MCP Group Governance and Charter Template", is a Process-type Specification Enhancement Proposal for the Model Context Protocol. David Soria Parra and Sarah Novotny wrote it, David Soria Parra sponsored it, and it was created on 2025-01-15. Its status is Final, which means the text is preserved to show the design as it was accepted. Changes made to the protocol after finalization do not appear in it. For authoritative requirements, go to the current MCP specification and its changelog.